**I picked Bedrock Mantle as the provider and now I'm staring at the credentials card. What goes in each box?**

Claude Desktop on 3P (third-party inference) shows four connection fields for Amazon Bedrock Mantle:

- **Credential kind**: choose **Static API key**, or **Helper script** if you use a credential helper, an executable that prints the token at runtime.
- **AWS region**: your region, such as `us-east-1`.
- **AWS bearer token**: your Mantle bearer token, which is an Amazon Bedrock API key. Enter it when **Credential kind** is **Static API key**.
- **Bedrock base URL**: optional.

Fill in the values that match the authentication approach you chose.